**Five ways to extend an agent in Claude Managed Agents, compared**

The API reference in the launch-your-agent skill shows five kinds of capability that an agent definition can declare.

| Kind | Field | Shape | Notes |
|---|---|---|---|
| Built-in tools | `tools` | `{"type": "agent_toolset_20260401"}` | 8 tools, `always_allow` |
| MCP tools | `tools` and `mcp_servers` | `{"type": "mcp_toolset", "mcp_server_name": ...}` | Default `always_ask` |
| Custom tools | `tools` | `{"type": "custom"}` | Executed by the client |
| Skills | `skills` | `{"type": "anthropic"}` or `{"type": "custom"}` with a `skill_id` | Two origins |
| Other agents | `multiagent` | `{"type": "coordinator", "agents": [{"type": "agent", "id": "agent_..."}]}` | Makes the agent a coordinator |

The eight built-in tools are `bash`, `read`, `write`, `edit`, `glob`, `grep`, `web_fetch` and `web_search`. The toolset's `default_config` and per-tool `configs` alter their settings; for instance, `configs:[{"name":"web_fetch","enabled":false}]` switches one off.

An MCP toolset points by name to a server declared in `mcp_servers` as `{"type": "url", "name": ..., "url": ...}`. A custom tool needs no such entry and is defined by its `name`, `description` and `input_schema`.

Anthropic skills use one of four ids: `xlsx`, `docx`, `pptx` or `pdf`. A custom skill looks like `{"type": "custom", "skill_id": "skill_abc123", "version": "latest"}`.

The starting policies differ: built-in tools begin at `always_allow` and MCP tools at `always_ask`. A third policy type, `auto`, leaves the decision to the server, which evaluates each call and then runs it, denies it or pauses for approval. That makes `auto` something other than a human checkpoint, so calls that a person must review should stay on `always_ask`.